**`@internal` helpers and `assert()` in the anthropic-sdk-php REVIEW.md**

The repository-specific "Don't report these" list in `REVIEW.md` of anthropics/anthropic-sdk-php has two entries. Reviewers of the Anthropic SDK for PHP do not report an `@internal` helper class declared in the file of its only user, unless it names a class from an optional package. They also do not report an `assert()` whose only job is to narrow a type for PHPStan, the static analysis tool, on a value the code already guarantees.